A subtitle-translation service sends the same long style guide ahead of every episode. Its developer wants a shell script to halt automatically when that guide is being billed as fresh input each time, without anyone reading logs.

A cache probe provides that signal for prompt caching on the Claude API. The probe is a scratch script that sends one representative request twice, byte-identical. Its failure condition is a zero in `cache_read_input_tokens` on the second request, which means nothing was read from the cache, and it reports failure through a non-zero exit code. In Python, with `second_usage` holding the second response's usage meters:

```python
import sys

if second_usage["cache_read_input_tokens"] == 0:
    sys.exit(1)
```

The calling shell script checks that exit status. Every run spends real tokens and may execute the project's tools, so it should run only with approval, and against a scratch environment if those tools change state.